Reading about a technique rarely makes it stick for one freelance copywriter. She learns by changing a sentence and watching what happens, and since she studies alone, she also needs a way to check her exercise answers.

Anthropic's Prompt Engineering Interactive Tutorial, a course in the anthropics/courses GitHub repository, covers both needs. Every lesson has an area at the bottom called the "Example Playground". There, learners are free to experiment with the examples from the lesson and see for themselves how changing a prompt can change Claude's responses.

The course also provides an answer key, published as a Google spreadsheet and linked from the tutorial's README. The copywriter can read a lesson, scroll down to its Example Playground to reword the examples, attempt the chapter's exercises, and then compare her work with the answer key.